The green check from **Test setup** appeared on Monday, and the developer of a museum audio guide assumed that all three of the museum's Claude workspaces would start writing to the new Google Cloud Storage bucket. None of them has been pointed at it yet.

Customer-owned storage in Enterprise Frontier Safeguards (EFS, in beta) keeps a workspace's Sealed Safety Data in a bucket in your own cloud account, and it's applied one workspace at a time. In the Claude Console, select the bucket for each workspace after it passes **Test setup**. With the Admin API, activate the bucket, then attach it to each workspace that should use it.

The museum also takes on a task. Anthropic Human Review is always off with EFS, so the museum's own team reviews Safety Cases.